**Where do the Agent Proxy's redact and strip options get configured? I can't find a switch for them.**

They are environment variables on the self-hosted Agent Proxy: `SELF_HOSTED_AGENT_PROXY_REDACT_HEADERS`, `SELF_HOSTED_AGENT_PROXY_REDACT_QUERY_KEYS`, and `SELF_HOSTED_AGENT_PROXY_STRIP_HEADERS`. Work in this order. Before redacting anything, look at the rules in your Claude Tag bundles and work out how the redaction affects them, since a rule that compares a redacted value changes behavior. Next, add the variable to the proxy's systemd service file if it runs on a VM, or to the pod spec if it runs in Kubernetes. Finally, restart the proxy.